**Q: What does the response look like when Claude wants to call a tool?**

One concrete case appears in the sample output of the Claude Cookbook recipe "Creating a customer service agent with client-side tools" (published April 3, 2024, using the `anthropic` Python SDK with the model set to `claude-opus-5-5`). After a request to cancel order O1, the first response had the stop reason `tool_use`. Its content held two blocks: a text block, then a `tool_use` block, which is Claude's request to run a tool. That block carried an `id` (`toolu_01W3ZkP2QCrjHf5bKM6wvT2s`), a `name` (`cancel_order`) and an `input` (`{"order_id": "O1"}`).

Because the text came first, the tool call was not the first block. The recipe finds it by type:

```python
tool_use = next(block for block in response.content if block.type == "tool_use")
tool_name = tool_use.name
tool_input = tool_use.input
```